While adding a new safety rule to a coding agent, a platform developer wonders how to block an action without leaving the agent stuck. He is adapting Anthropic's Long-Horizon Coding Agent Demo (riv2025-long-horizon-coding-agent-demo), an archived AWS re:Invent 2025 project built on the Claude Agent SDK, where security hooks can deny what the agent tries to do.

The demo has a standard format for denials: `_deny_response()` in `src/security.py`. It returns a structured dict, and the Claude SDK presents that dict back to the agent as an error message, which allows the agent to try a different approach. One existing case is test verification: if the agent tries to mark a test as passing without reading the screenshot, the hook returns a deny response with an explanation. His new rule should deny through the same function.